**How do I pull down the actual files for a specific version of a plugin in our Claude Enterprise org? I can't work out which call gives me the contents.**

Use the Download Plugin Version Archive endpoint of Anthropic's Plugins API:

```
GET /v1/organizations/plugins/{plugin_id}/versions/{version}/content
```

It returns that one version's `.zip` archive exactly as stored. The Plugins API is for Claude Enterprise organizations only, excluding those with HIPAA readiness enabled. One thing to know before you script it: when the plugin comes from a member's personal plugin marketplace, the download can be recorded on the Compliance API activity feed.